A yoga teacher named Dev has found a site whose calm look suits his classes. What he likes is hard to pin down: the generous gaps between blocks, the rounded cards, the way it reads on his phone. He wants to know whether a copy would keep such details or only borrow the colours.

WeInc's listing for Copy Any Design, its plugin in the Claude marketplace, names what is carried over. It says that the rebuilt site has the "same sections, grid, spacing, type, colours, corners, shadows and phone layout". The gaps Dev noticed are the spacing, the rounded cards are the corners, and the small-screen view is the phone layout. The content is different, because the site is filled with the user's own name and words. If the preview differs from what he hoped for, the listing suggests asking Claude, "Make it closer to the original".